Consider a coding agent deep into a session of tool calls. On plain Claude Messages API requests, each step uploads all earlier messages again, and the API validates and tokenizes all of them again. If the server keeps the history briefly, the step's request shrinks and most of that processing is limited to what was just added, which keeps time to first token lower and more even as the history builds. Long loops like this one benefit the most from the feature, which is in beta and is named message threads.